Headings, bold text, and other markdown clutter bother Samuel, who prefers a bare terminal. He wants plain text on screen but worries that altering replies would change what Claude remembers having said.

Claude Code's `MessageDisplay` hook suits this. It runs while an assistant message streams and can return `displayContent` to replace the text being shown. Its uses include stripping markdown for a minimal display and transforming the text an Agent SDK application shows its users.

The replacement changes only what is rendered on screen. The transcript and what Claude sees keep the original text, so Samuel's stripped version never feeds back into the conversation. When he wants to see a reply as Claude wrote it, verbose mode shows the original. The hook can't block a message, and omitting `displayContent` displays the original text.